A patent-search startup wants plain-language summaries of 60,000 filings for its index. Its script sends them to Claude one at a time over a weekend at full price, even though nobody will read a summary until the index is rebuilt days later.

Work that can wait belongs on Claude Platform's Message Batches API. It accepts ordinary Messages API requests, processes them asynchronously (the answers are collected later instead of returned on the spot), and bills all token usage at 50% of standard prices.

The trade-off is time. Most batches complete within 1 hour, but the maximum is 24 hours, so the startup should submit at least a day before the rebuild. The search box, where a user waits for a reply, is a poor match for that delay and should keep using regular Messages API calls.